**`anthropic_beta_claude_tag_bundle_target`** is a data source in the Anthropic Terraform provider, which is published on the Terraform Registry as `anthropics/anthropic` and is in public beta. It represents one Bundle attached to one Slack channel or one Slack workspace. That single attachment is called a Bundle Target. The provider's documentation notes that more types of target can be added, so Slack channels and Slack workspaces are the current kinds and not necessarily the final list.

```hcl
data "anthropic_beta_claude_tag_bundle_target" "example" {
  bundle_id = "capp_..."
  target_id = "btgt_..."
}
```